Five minutes is all a museum kiosk can wait for an agent to assemble a custom tour before it falls back to the standard one. The developer wrote his own Python loop that polls the Claude Managed Agents session for events, and he needs the limit to be measured in real elapsed time.

Read timeouts in `requests` and `httpx` can't supply that. Settings such as `timeout=(5, 60)` and `httpx.Timeout(120)` are per-chunk, resetting on every byte. A hard wall-clock deadline comes from one of two places. The first is tracking `time.monotonic()` at the loop level and bailing out explicitly:

```python
deadline = time.monotonic() + 300
while True:
    if time.monotonic() >= deadline:
        break
    poll_once()  # the developer's own function
```

The second is wrapping the call with `asyncio.wait_for()`:

```python
await asyncio.wait_for(poll_until_done(), 300)  # the developer's own coroutine
```

The Anthropic Python SDK remains the preferred choice over raw HTTP polling.